Membership of the Claude Code workspace on Claude Platform is a result of signing in. Each organization member who signs in to Claude Code with a Claude Console account is added to the workspace automatically, the first member and all later ones alike. At sign-in, Claude Code also mints an API key for that user inside the workspace. Keys there cannot be created manually from the Console.